A freelance developer maintains a Mac app for remote music lessons. It has run on an old copy of Zoom's video toolkit for a long while, and he wants to skip straight to a much newer one. His worry is that calls he relies on may be on their way out.

For that situation, the macOS Video SDK versioning reference in the partner-built Zoom plugin for Claude advises: "Track deprecated APIs from reference pages before jumping versions." A deprecated API is one marked as outdated.

The order is part of the advice. Before he changes the version of the Zoom Video SDK for macOS, he goes through the reference pages, notes which APIs are deprecated, and compares that list with the calls in his app. The version jump comes after that tracking is done.